The lead of a team that builds a company's most valuable technology has resisted letting an agent run without approval prompts. He asks whether automated checks can be made stricter or looser for his group's work. Teams in a similar position at Garner Health found that they could. In Claude Code's auto mode, a classifier evaluates each action and blocks the ones that look potentially harmful. Anthropic's August 7, 2026 article "Running auto mode in production" reported that Garner's teams working on core intellectual property had been the most skeptical of skipping permissions before auto mode. Those teams learned to tune the classifier's injected prompts, making them more or less permissive to suit their work. Out of the box, the article said, the classifier had needed little tuning at Garner.